Set Workspace Rate Limits is how Claude Platform's Rate Limits API updates a workspace: one call sets or clears overrides for one rate limit group. Its `rate_limit_id` is the top-level `id` of the matching entry in the organization endpoint's response. The `rlg_` `id` nested inside the entry's `group` is the wrong value. The lower of the override and the organization-level limit applies, and changes take effect within about an hour. Claude Platform on AWS lacks this capability. A Python example:

```python
import anthropic

client = anthropic.Anthropic()  # Admin API key

client.organization.workspaces.rate_limits.update(
    "rlt_01NwFawrTvAijwqn8AjKVBPS",
    workspace_id="wrkspc_01JwQvzr7rXLA5AGx3HKfFUJ",
    limits=[{"type": "requests_per_minute", "value": 1500}],
)
```